**Anthropic headers accepted by Create Action URL**

*I'm writing a thin HTTP wrapper around the Claude API's user profile endpoints and want to type the headers properly. For the call that creates an action link, which `anthropic-*` headers does it take, and must I send them all?*

The beta Create Action URL endpoint (`POST /v1/user_profiles/{user_profile_id}/action_urls`), which creates a link that sends a profile's end customer to the Verification Portal, accepts three such headers. All three are optional:

- `anthropic-version`: a string, for example `2026-10-21`
- `anthropic-beta`: an array of `AnthropicBeta` values
- `anthropic-workspace-id`: a string

In your wrapper, type `anthropic-beta` as a list and the other two as plain strings, and let callers omit any of them. A typical curl request also carries `Content-Type: application/json` and an `Authorization: Bearer` header.